**Q: Our back end runs on Kubernetes. How do I tell my Linked billing OAuth app to trust its tokens?**

Open the app's **Client authentication** tab in the Claude Console. This applies to Linked billing, in beta on the Claude API, where customers pay through their own Claude organization.

First choose the **Identity provider**, meaning the issuer that signs your back end's tokens. Kubernetes is one example, as are AWS and Google Cloud. To add an issuer, click **Register a new issuer**, complete the form, and click **Register**.

Next define which tokens match. You can enter a **Subject pattern**, which is compared with the token's `sub` claim, or set claim conditions under **Advanced match options**. Click **Save** to finish.